Claude for Excel, PowerPoint, Word, and Outlook respect sensitivity label blocking, a beta feature for Enterprise plans. Claude doesn't work with an open document, email, or draft that has a blocked Microsoft Purview label or whose label it can't check, and the pane shows a message instead. There is one gap: if an add-in can't load the organization's list of blocked labels, Claude may read and work with blocked content until the list loads.